The E2e plugin, a Claude marketplace plugin for writing, running and debugging tests, asks the user before it takes certain actions, according to its marketplace listing. The listing names three kinds of action that it asks about first: saving a telemetry ID, installing other tools, and writing files of four types, which are config, skills, tests and reports.